**BSD-3-Clause code inside the Anthropic SDK for Python**

One directory of the Anthropic SDK for Python, `src/anthropic/_vendor/httpx_aiohttp/`, holds its own `LICENSE` file with the complete BSD-3-Clause text. Those terms cover code whose copyright Karen Petrosyan holds, dated 2025. The upstream project is at github.com/karpetrosyan/httpx-aiohttp, and the release that was copied into the SDK is 0.2.0 of httpx-aiohttp.